A board-game café stores its rulebooks as PDFs, and a developer wants Claude to read them with Python. Her first attempt defines the PDF format, argues for one library over others and mentions installing it with pip, all before any code appears.

In an Agent Skill on Claude Platform, that style is the too verbose version and runs to approximately 150 tokens. The concise version of the same section takes approximately 50 tokens, with one line naming pdfplumber and a short snippet:

````markdown
## Extract PDF text

Use pdfplumber for text extraction:

```python
import pdfplumber

with pdfplumber.open("file.pdf") as pdf:
    text = pdf.pages[0].extract_text()
```
````

It can be this short because it assumes that Claude already has information about PDFs and about how libraries work. The saving matters because, once Claude loads the Skill's `SKILL.md` file, every token competes with conversation history and other context.